Anyone looking for a single bundle of Agent Skills devoted to organic social media posts will find one in the Claude marketplace on claude.com. The bundle holds 15 skills, and its listing calls them platform-neutral. The marketplace carries it as a plugin under the name Social Posts Skills - Automations.app.